Member `tool_use` blocks are how Claude asks for desktop actions from the computer use toolset, `computer_toolset_20260801`; a member is one action such as `screenshot`, `left_click` or `type`. Before producing any, a model such as `claude-opus-5-6` assesses whether acting on the desktop can help with the user's query. When it can, the Messages API response contains at least one such block and has a `stop_reason` of `tool_use`. A `text` block may come first in the same `content` array.